Quo, a business phone system offered as a plugin in the Claude marketplace, lets users put questions to Claude about their customer interactions once it is connected. According to its listing, the aim of those questions is to uncover two things: patterns in what customers are saying, and places where opportunities may be lost.